A junior developer at an insurance broker is wrapping two search indexes in one Python class. A teammate has already passed a number where the question belonged, and another created the wrapper with nothing inside it. He wants to know which mistakes to catch up front.

The notebook version of the hybrid-search `Retriever` class in Claude Academy's "Claude with Amazon Bedrock" course validates its inputs. Its relevant signatures are:

```python
def __init__(self, *indexes):
def search(self, query_text, k=1, k_rrf=60):
```

It raises errors in four cases: when no indexes are supplied, when `query_text` isn't a string, when `k` isn't positive, and when `k_rrf` is negative. The two numeric checks differ, since `k` is rejected at zero or below while `k_rrf` is rejected when negative. The first two checks would catch both of his teammates' mistakes.